Two services at a regional bank's internal tools group call Anthropic through the same TypeScript package, yet Omar noticed in his request logs that they reached different endpoints. One lockfile listed version 0.1.0 and the other 0.2.0. He also wanted to know which of the two could work with the endpoint for organizations.

The release history of the google-cloud-sdk package in Anthropic's TypeScript SDK answers both questions. Version 0.2.0, released on 2026-10-20, started using the v1 endpoints and added the organization endpoint. The service on 0.1.0, which came out on 2026-10-14, predates both changes, while the service on 0.2.0 has them.

To bring the older service in line, Omar can upgrade it to 0.2.0. Going further needs more care, since version 1.0.0 (2026-10-21) added support for API version 2026-10-21 and was marked as a breaking change.